**Q: I administer Claude Code for my company. Can I stop developers from running it with permission checks turned off?**

Yes. The mode you mean is `bypassPermissions`, which developers enable at launch with `claude --permission-mode bypassPermissions`, the equivalent `--dangerously-skip-permissions` flag, or the `permissions.defaultMode` setting. To block it, set `permissions.disableBypassPermissionsMode` to `"disable"` in managed settings.

Most tool calls run unreviewed in `bypassPermissions` mode, so prompt injection or unintended actions can go unchecked. Developers who want far fewer permission prompts while keeping background safety checks can be pointed to auto mode.